Singers in a community choir log in to a sheet-music library with their Claude accounts, and the logins succeed. Yet the volunteer developer opens the app in the Claude Console and finds no lasting link for any of them.

The missing piece is offline access, the approval that lets an app keep its access after the user has signed in with Claude. When a singer signs in and approves it, Anthropic makes a sign-in connection, the record of a lasting link between the library and that singer's Claude account. A sign-in without offline access makes no connection, however well the login went.

To get connections, the library has each singer sign in again and approve offline access. Signing in with Claude is a prerelease Beta Service, so its endpoints, parameters, and behavior can change, and it might not be suitable for production use.